**If the first search comes up short, do I send a follow-up request so Claude can try again?**

*I've sketched a retry loop around my Messages API call and wonder whether I'm overbuilding.*

A second search doesn't need a second request. Once the web search tool is in a request's `tools`, a supported model such as `claude-opus-5-6` determines from the prompt when to search. The API then runs the search and hands Claude the results, and that cycle can repeat multiple times within the same request. A question comparing two companies' stock prices, for instance, can involve more than one round.

The final response, with its cited sources, arrives at the end of Claude's turn. To bound the number of searches in a turn, set `max_uses` on the tool.